A head of research at an investment firm worries that her analysts cannot read new filings and data as fast as they arrive, and she wants to know whether any firm has software watching that flow at scale. One reported case is Balyasny Asset Management (BAM), a global, multi-strategy investment firm. In an interview with Anthropic published September 17, 2026, BAM's Chief AI Officer, Charlie Flanagan, said that some BAM teams were already running over 300 agents that analyze new data and information constantly. An agent here is an AI system that is given an outcome and keeps working until it is complete. Flanagan named two benefits: the teams get to insights faster, and they do not miss anything. The figure applies to some teams at BAM, and both the number and the benefits are Flanagan's own account.